An agent in Claude Managed Agents can reach a point where it cannot continue without the application. It may have called a custom tool and need the result, sent as `user.custom_tool_result`. It may instead have a tool call held for approval and need a verdict, sent as `user.tool_confirmation`. In both situations the session sits idle and blocked on that event, and the state is reported as `stop_reason: requires_action`.